Only two workers handle untrusted documents in the `diligence-grid` cookbook of anthropics/claude-for-legal, and neither can write. They are `doc-reader`, which reads through Box, Google Drive and iManage connectors, and the connector-free `extractor`; each has just `Read` and `Grep` and hands back length-capped, schema-validated JSON. Structured data is all that reaches the orchestrator and `normalizer`, whose tools are `Read`, `Grep`, `Glob` and `Agent`, with read-only Definely as the one optional connector. The Write permission belongs to `grid-writer`, which has `Read` and `Write`, no connectors and no contact with untrusted documents.